**Optimizing an existing NVFLARE job with Auto-FL**

When an NVIDIA FLARE (NVFLARE) job already exists and the goal is to optimize it with Auto-FL and an agent's assistance, the NVIDIA FLARE plugin for Claude has a skill for the task. It applies in three settings: simulation, POC, and production. Three kinds of work are ruled out by the skill's own description, namely converting code, work that is only diagnosis, and setting up a deployment. The skill is named `nvflare-autofl`.